A fragile chain of text-trimming commands sits in the tooling folder of a language-flashcard app. Its only job is to strip braces and quotation marks from a list of Claude Managed Agents agents until the identifiers remain.

The `ant` CLI is designed to compose with standard shell tooling, so that cleanup can go. On a list endpoint, `--transform id` selects the ID field and `--raw-output` prints it without quotes. The result is one bare ID on each line, which tools such as `head` and `xargs` accept directly:

```bash
ant beta:agents list --transform id --raw-output | head -1
```

That line prints the first agent ID. To run a command over the IDs instead, the developer pipes the same output into `xargs`.